A customer-success manager at an invoicing company keeps a long help article that walks new users through Claude's menus to hook up the company's MCP server. People still get lost, and she would rather send a single link in the welcome email.

Claude connectors of both kinds have a shareable URL. A developer can place it in the company's own documentation, behind a **Connect to Claude** button, or in an onboarding email.

A directory connector, listed in Anthropic's directory after review, gets a directory link:

```text
https://claude.ai/directory/connectors/SLUG
```

A custom connector, which isn't in the directory, uses an install link that prefills the **Add custom connector** dialog:

```text
https://claude.ai/customize/connectors?modal=add-custom-connector&connectorName=NAME&connectorUrl=ENCODED_URL
```

Custom connectors can also be added by entering the URL manually. Her company's server is not listed, so the install link goes in her email, and each user reviews and confirms the prefilled values.